The ib-check-deck skill in Anthropic's Pitch Agent plugin does not stop at what its number-extraction script flags. It gives Claude three more number checks for an investment banking deck. Calculations must be correct: totals sum, percentages add up, and growth rates match the endpoints. Unit style must be consistent, with the deck picking one of $M or $MM and sticking with it. Time periods must be aligned, with FY, LTM and quarterly figures explicitly labeled.